When a code fetch fails on his team's servers, Emre can't tell which Claude Code cloud session the log line belongs to. He also wants his fetch script to make API calls on behalf of that session.

His script is the `checkout` lifecycle hook, which replaces the runner's built-in clone and fetch in a Claude Code self-hosted environment (public beta on Team and Enterprise plans). The runner gives it what he needs. `CLAUDE_RUNNER_SESSION_ID` holds the session ID in the tagged `session_...` form, for logging and correlation, and `CLAUDE_RUNNER_SESSION_UUID` holds the same ID in canonical UUID form. For session-scoped calls, `CLAUDE_RUNNER_API_BASE_URL` is the Anthropic API base URL and `CLAUDE_CODE_SESSION_ACCESS_TOKEN` is the session access token.

Behind a self-hosted Agent Proxy, the runner must register directly before the hook can verify that token or send it anywhere except a git fetch from Anthropic-managed git.